**Sign in with your organization: Claude Desktop on Claude for Government**

Sign in with your organization is the option to choose once Claude Desktop has restarted with the Claude for Government bootstrap address. The app displays a pairing code, and the sign-in is completed in the browser. On returning to the app, check the email address and select Continue if it asks you to confirm the account. A small window then asks to apply settings. Select Allow only after confirming that the address it lists is on your agency's Claude for Government host.